Fetching the next batch of Claude Tag Slack channels from the Claude API means reusing the `next_page` string from the response just received. The string is opaque and is sent back as it came. One setting has to stay constant: a cursor obtained with `include_inherited=true` continues only a request that also has `include_inherited=true`, because a cursor is tied to that value. On the beta List Slack Channels endpoint (`GET /v1/organizations/claude_tag/slack_channels`), the cursor travels in the `page` query parameter.